Bluenote CEO Fatima Sabar explained her company's choice of model in Anthropic's customer case study. "What brought us to Claude was deep alignment around reliable and responsible AI," she said. Bluenote builds AI agents for life sciences organizations, and Sabar tied the decision to that industry's standards: "In life sciences, the bar is extremely high for accuracy, traceability, interpretability, and data provenance."